Saved commands and skills with doubled backslashes needed a review on Windows after the update of 2026-12-09. In Code sessions, two backslashes in a row were no longer altered and reached the command as they had been typed. The reason was a change in how Claude Desktop v18.57950.2 handled Bash commands on Windows, which preserved double backslashes as written.